The testing section of plugin-dev's skill-development checklist names four things to confirm about a Claude Code plugin skill before finalizing it. The skill should trigger on the user queries it is expected to handle. Its content should be helpful for the intended tasks. No information should be duplicated across files. And its references should load when they are needed.